A library catalogue assistant gets three requests from Claude in a single turn: click the search box, type a book title, press a key. The click fails because the page changed. The developer stops there, since the search box was never selected, but two requests are still waiting for answers.

With the browser use tool (`browser_toolset_20260801`) on the Claude API, several calls in one turn form a batch. After the `left_click` fails with its stale-reference error, the later `type` and `key` calls each get a separate error `tool_result` saying that they were skipped:

```json
{
  "type": "tool_result",
  "tool_use_id": "toolu_01FkP8rTz6uYh2mNq4LsXw7v",
  "toolset_name": "browser",
  "is_error": true,
  "content": "Not executed: an earlier action in this turn failed."
}
```

Each skipped call needs its own result because the API returns an `invalid_request_error` when a browser call from an earlier turn has no matching `tool_result`.